**`inferenceGatewayOidc` in Claude Desktop on 3P**

`inferenceGatewayOidc`, shown in the app as "Gateway SSO IdP (OIDC)", is a managed-configuration key of Claude Desktop on 3P. It is an object, available since version 1.6889.0, that describes an external identity provider (IdP) for signing in to an inference gateway. After sign-in, the user's token from that issuer goes to the gateway as the Bearer credential. The gateway has to check the token's audience claim (`aud`), because without that check it accepts any token from your tenant. The key is deprecated in favor of `inferenceIdpOidc` but keeps working.